`created_at` is the timestamp `axt-verify run` uses to choose where it starts reading Access Transparency events on the Compliance API Activity Feed. Once the checkpoint checks on the beta transparency log are done, it goes back 7 days from the newest event the previous run read, pages forward, rebuilds each event's leaves (its log entries) and verifies an inclusion proof against them. That span exceeds the feed's 2-business-day delivery time, so late or out-of-order events are caught. Older history is not re-checked. `--overlap` changes the duration.